# What happens to a summary after it is written

A `compaction` block is produced once and then sent many times. In the Claude Messages API's beta threshold compaction, the block holds a summary written when input tokens reached the trigger, and the client must pass it back on later requests. Two questions follow: what the repeated sending costs, and how prompt caching applies.

Returning an existing block triggers no further summarization charge. With the `compact-2026-01-12` beta enabled, each response includes a `usage.iterations` array, but a `compaction` entry joins it only when that request starts a new compaction. On turns that simply reuse the block, the top-level `input_tokens` and `output_tokens` are accurate.

Caching can be set in two places. A breakpoint on the block caches the summarized content for later requests. A second breakpoint, closing the system prompt, caches that prompt separately from the conversation. This Python SDK call to `claude-opus-5-6` sets both:

```python
client = anthropic.Anthropic()
response = client.beta.messages.create(
    betas=["compact-2026-01-12"],
    model="claude-opus-5-6",
    max_tokens=16000,
    system=[
        {
            "type": "text",
            "text": "You tutor students in statistics...",
            "cache_control": {"type": "ephemeral"},
        }
    ],
    messages=[
        {
            "role": "assistant",
            "content": [
                {
                    "type": "compaction",
                    "content": "[summary text]",
                    "cache_control": {"type": "ephemeral"},
                },
                {"type": "text", "text": "Based on our conversation..."},
            ],
        },
        {"role": "user", "content": "Explain confidence intervals next"},
    ],
    context_management={"edits": [{"type": "compact_20260112"}]},
)
```

The `system` argument is a list of text blocks here, because `cache_control` is a key on the block. The messages that preceded the summary were dropped in this example; with async tools, keeping them is the only option that is always safe.